`cache_control` can be set on the Claude API's `messages.create()` call itself, outside any content block. In that top-level position it auto-places the breakpoint, the point where the cached prefix ends, on the last cacheable block of the request. The field looks like this:

```json
"cache_control": {"type": "ephemeral"}
```

This is the simplest way to use prompt caching. It suits requests that don't need fine-grained control over where the breakpoint lands.